**I dump raw API bodies from Claude Code to a directory, but I assume there's no built-in way to tell which response belongs to which request. Is that still the case?**

Not since Claude Code 2.1.274. That release improved the output you get from the file form of the OpenTelemetry setting:

```
OTEL_LOG_RAW_API_BODIES=file:<dir>
```

The output now includes a new file, `index.jsonl`, and events carry two attributes, `request_body_id` and `message.id`. Together these link every response to the file that holds its request and to the matching message in the transcript. If you run 2.1.274 or later, you can follow those links to pair responses with requests and transcript messages.